**Annotated listing: the mail block of a self-hosted Claude Managed Agents server, line by line**

Self-hosted Claude Managed Agents is available on request: you contact your Anthropic account team for access. Once a server is running a release that includes risk detection, this block in the settings file tells it how to send risk detection alerts.

```yaml
mail:
  host: smtp.example.com
  from: cma-server@example.com
  recipients:
    - alerts@example.com
  username: mailer
console:
  url: https://cma.example.com
```

- `host` names the SMTP server, and `from` is the sender address.
- `recipients` is a shared list. All addresses in it receive every email and can see one another.
- `username` is the sign-in name. Delete the line, and set no password, if the SMTP server accepts mail without sign-in.
- `console.url` is the address that the emails link to. A file that already contains `console` needs only the `url` line added inside it. With two `console` sections, the server won't start.

No password appears in the listing, because the server takes it from the environment variable `CMA_MAIL__PASSWORD`. Docker Compose deployments set that variable in `.env`. Kubernetes deployments keep it in the `cma-server-keys` Secret, in the Secret that `server.secretName` names if that value is set, or under the earlier names if the values file has `earlierNames: true`.

The destination of the block varies too. A stack that uses the quickstart's mock sign-in provider reads it from `compose.config.oidc.yaml`. On Kubernetes, indent it under `config` inside the `server` block that your values already have. Starting a fresh `server` block is a trap: given two blocks of the same name, Helm uses the last one and raises no error.